**Q: I heard Claude Code can exchange files with connectors now. I assume that works in my `-p` scripts as well?**

It doesn't. Claude Code 2.1.354 added file transfers with connectors in both directions, and both work in the terminal, VS Code and the desktop app, but not with `-p`.

For sending, Claude Code can pass local files to connectors that support it, and Claude asks before the first file goes to each connector. For receiving, files that a connector offers are saved in `connector-downloads` under `~/.claude/projects`. On Team and Enterprise plans there is one more condition for either direction: an owner has to turn on File transfers.